Every release, a QA tester named Darnell walks through the same job-application flow on his company's site. He goes to the careers page, types a name, fills in the rest of the form, attaches a résumé file, presses submit and deals with a confirmation pop-up. He would like to hand these steps to his coding agent.

Each step matches something in the Chrome DevTools plugin from the Claude marketplace. The plugin automates browser interactions with tools for clicking, typing, filling forms, uploading files, navigating pages and handling dialogs. The attachment corresponds to file uploading, and the pop-up corresponds to dialog handling. Darnell uses the plugin by asking Claude to interact with the running application in Chrome and describing the flow he wants carried out.